The Pricing page of Claude Platform, found at https://platform.claude.com/docs/en/about-claude/pricing, carries the full price list. Batch discounts, the reductions applied to Batch API requests, are part of that list, and so are prompt caching rates. For Claude Sonnet 5, as one example, base input costs $2 per million tokens, output costs $10, a cache read costs $0.20, and the Batch API takes 50% off input and output. Cache read pricing varies from one Claude model to another.